**A new build in a Plugins API release pipeline, blocked by its scan**

A new build is a plugin version uploaded through a release pipeline after setup, using Claude Platform's Plugins API. The plugin is pinned at that stage, so members keep the served version while a content scan blocks the build. To check again, let a later run skip the upload and begin at the step **Check the new version's scan** with the version ID you kept. You can still upload later builds, and any upload is made as the next build. Stop checking the blocked build after you promote a later one.